**Q: I'm new to month-end close and I'm using the reconciliation skill from Anthropic's finance plugin. I have an outstanding check that's 20 days old. My guess is I just keep an eye on it for now. Is that right?**

Yes. In the aging analysis of the reconciliation skill in Anthropic's finance plugin, an item aged 0-30 days has the status "Current", and the action is only to monitor it, because it is still within the normal processing cycle. The treatment changes if that check remains open at 31 days. From 31 to 60 days the item is "Aging", and the skill says to investigate by following up on why it has not cleared. Your 20-day check needs watching, while a 45-day check would need an inquiry.